Sending a Plugins API write that leaves every field and setting as it was produces no entry on a Claude Enterprise organization's Compliance API Activity Feed. Writes that do change something are recorded there and attributed to the key that sent them. You can match those entries against `created_by` on plugins and versions, because a key's creations show the identical actor. That actor is an `api_actor`, and it carries the key's `apikey_` ID.